# Decision Guide: Which Quality Call Fits the Question?

An app on the Zoom Meeting SDK for Windows can ask about meeting quality in several ways. The service quality example in the Zoom plugin of Anthropic's knowledge-work-plugins repository supports the following choices.

**"How good is my video?"** Call `meetingService->GetVideoConnQuality(true)` for the video the local user sends, or pass `false` for the video arriving. At least 2 users must be sending/receiving video.

**"How good is my audio?"** Use `meetingService->GetAudioConnQuality(true)` for outgoing audio and `GetAudioConnQuality(false)` for incoming audio. The condition is that at least 2 users are actively sending audio.

**"How good is the screen share on my side?"** `meetingService->GetSharingConnQuality(true)` grades the share that the local user sends, while `GetSharingConnQuality(false)` grades the one being received. The session needs at least 2 users, and at least one must be sharing a screen.

These three methods return a `ConnectionQuality` level, such as `Conn_Quality_Good`, and not a measurement.

**"What are the latency and packet loss figures?"** Go through `ISettingService` instead. Create it with `CreateSettingService(&settingService)`, confirm that the pointer is not null, call `settingService->GetStatisticSettings()`, and check the returned `IStatisticSettingContext*` as well. Then pick `QueryVideoStatisticInfo`, `QueryAudioStatisticInfo` or `QueryShareStatisticInfo`. Each fills an `ASVSessionStatisticInfo` struct, from which the plugin's example reads `latency`, shown in ms, and `packetLossAvg`, shown as a percentage.

**"How are the other participants doing?"** The three getters cover the local user only. Updates for all users arrive through the `onUserNetworkStatusChanged` callback of `IMeetingServiceEvent`.